A warehouse scheduling assistant runs on Claude Fable 5.2. When a dock closes mid-shift, the developer wants to tell the model without touching the original prompt, and asks whether doing so means opting into a beta.

An ordinary text update does not. On Claude Fable 5.2, the Claude API accepts a plain mid-conversation `role: "system"` message with no beta:

```json
{"role": "system", "content": "Dock 4 is closed (was open)."}
```

Appending it also keeps preserved thinking intact, meaning earlier `thinking` blocks still match the conversation they were produced in.

A beta is needed for only two related features. The `clear_at` field, which scopes a system message to one turn, uses `mid-conversation-system-clear-at-2026-08-21`. The tool-change blocks, `tool_addition` for announcing a tool and `tool_removal` for withdrawing one, use `mid-conversation-tool-changes-2026-07-01`.